A music notation app checks Anthropic's access records from a throwaway container that starts empty each night and reads even the log's name from the response. Such a check compares the server only with itself.

Verification of the Access Transparency transparency log (beta) runs on the customer's own infrastructure, and whatever the Compliance API returns is untrusted until it verifies against two things the customer holds. One is the origin, the string `axt.anthropic.com/<your organization UUID>`, which the customer derives. The other is the checkpoint saved on the last run; a checkpoint is the signed statement committing to all entries so far.

So the container needs lasting storage. Every run finishes by saving the checkpoint it verified and a record of each verified event. Those saved items are the evidence, and the next run starts from them.